**Q: A colleague told me that even a headless bot built on the Zoom Meeting SDK for Windows has to pump Windows messages, or none of its event handlers run. Is that true?**

Yes. According to the Windows Meeting SDK skill in the partner-built Zoom plugin for Claude, an application using this SDK must run a Windows message loop, which is code that repeatedly retrieves queued Windows messages and dispatches them. The skill's explanation is that the SDK uses Windows COM/messaging for its async callbacks. Without `PeekMessage()`, the SDK still queues its messages, but they are never retrieved or dispatched, so the callbacks never execute. The skill marks this step as critical and puts its warning in capitals: "WITHOUT THIS, CALLBACKS WON'T FIRE!"